The connector-neutrality file of Anthropic's small-business plugin lists the peer connectors in each finance and commerce category. Accounting ledger covers MYOB, NetSuite, QuickBooks, Xero and Zoho Books. Payroll covers Gusto and QuickBooks Payroll. Payments covers PayPal, Square and Stripe. Storefront and point of sale, the category that holds orders and stock, covers Shopify and Square. The names appear alphabetically, which is the order every list in the plugin uses when it names more than one connector.